A newsroom revives a live-captioning cleanup tool from an older repository. Its configuration asks Claude Opus 4.8 for the quicker speed setting, and the request now comes back with an error. The developer considers stepping down to Claude Opus 4.7 to see whether that helps.

It won't. Fast mode, the option requested with `speed: "fast"`, has been removed for both Claude Opus 4.7 and Claude Opus 4.8. Setting it on either model returns an error.

The tool runs on Claude Managed Agents (beta), where fast mode works on Claude Opus 5.5 (Claude API and Claude Models on Google Cloud (Anthropic managed)) and on Claude Opus 5 (Claude API only). To keep fast mode, he changes the agent's `model` config, shown here in Python:

```python
model={"id": "claude-opus-5-5", "speed": "fast"}
```